To remember who touched the connection secret, the three admins of a film-equipment rental assistant keep a shared spreadsheet and add a row whenever one of them views or replaces it. Rows get forgotten. Claude Platform already keeps a record of these events for MCP tunnels, the research-preview feature that connects Claude to MCP servers in a private network.

The tunnel token, which the tunnel stack in that network uses to dial in, sits in the **Connection** section of the tunnel's detail page in the Claude Console. Each click on the eye icon (**Show token**) is a reveal, and each click on **Rotate token** is a rotation. Every reveal and every rotation is written to the organization's Compliance API activity log, so the team can consult that log for these events instead of relying on the spreadsheet.